**Surveying per-group Claude Code managed settings in TypeScript**

For an overview of the Claude Code managed settings across an organization's RBAC (role-based access control) groups, a GET on /v1/organizations/claude_code/managed_settings/rbac_groups returns summaries, one cursor-paginated page at a time. The page type is `BetaClaudeCodeRBACGroupManagedSettingsSummariesPageCursor`, which differs from the `BetaClaudeCodeRBACGroupManagedSettings` object that `rbacGroups.retrieve` gives for a single group. The Anthropic TypeScript SDK makes the overview request through the beta method `client.beta.organization.claudeCode.managedSettings.rbacGroups.list`.

```typescript
const { rbacGroups } = client.beta.organization.claudeCode.managedSettings;

const summaries = await rbacGroups.list({ ...params });
```